**Q: I've been building on Anthropic's API for a while and just got "Output blocked by content filtering policy". Is this a known message, and is it explained anywhere?**

It is a known error message that Anthropic's commercial customers can receive, and Anthropic has an article devoted to it. The title is "Why am I receiving an 'Output blocked by content filtering policy' error?", and it explains why the error occurs. The article is published in the Anthropic Privacy Center at privacy.claude.com, within the Commercial Customers collection. That collection applies to the API, the Console, and the Team and Enterprise plans, so it covers your use of the API.